**Opening an MCP App and acting inside it take different functions**

Opening an MCP App's UI in Claude and letting Claude act within that UI are separate registrations in the MCP Apps SDK. The tool that opens the view (the rendered instance of the UI) is registered in server code, with `registerAppTool`. A tool that changes the view while the user has it open, such as one that adds milk to a shopping list, is an app tool and is registered in the view's own script. The function for that second job is `app.registerTool`, which is easy to confuse with the server helper.